**Why `tunnel-data` is owned by UID 65532 in MCP Tunnels**

When MCP Tunnels, which is in private beta, is deployed with Docker Compose, the container runs under the non-root UID 65532. To let it write to the bind-mounted host directory, ownership of that directory is handed to the same user and group ID. These commands create the folders, move into them, and make the ownership change on `tunnel-data`:

```shell
mkdir -p mcp-gateway/{config,tunnel-data}
cd mcp-gateway
sudo chown 65532:65532 tunnel-data
```